**`default_config` with `"enabled": False` in `agent_toolset_20260401`**

In Claude Managed Agents (beta), setting `"enabled": False` in the `default_config` of `agent_toolset_20260401` turns the toolset's tools off by default. Entries in `configs` then switch individual tools on by name, which produces an allowlist. This Python value for the `tools` parameter of `client.beta.agents.create` defines a read-only researcher:

```python
tools=[{
    "type": "agent_toolset_20260401",
    "default_config": {"enabled": False, "permission_policy": {"type": "auto"}},
    "configs": [{"name": n, "enabled": True} for n in ("read", "glob", "grep", "web_fetch", "web_search")],
}]
```